**How to Handle Recurring and Ongoing Work in Claude Cowork**

Anthropic's product guide for Claude Cowork lists six key capabilities: local file access, sub-agents, real deliverables, long-running work, scheduled tasks and Projects. Three of them deal with work that stretches over time, whether it repeats, runs long or continues from one session to the next.

**1. Group related tasks in a Project.** A Project is a workspace of its own for a set of related tasks. It holds files, context, instructions and memory, and all of these persist across sessions.

**2. Save a task that will be needed again.** With scheduled tasks, a task is saved once and does not have to be written out each time.

**3. Decide how the saved task runs.** There are two options. The task can run on demand, whenever the user wants it. It can also be set to run on a cadence, meaning a regular rhythm. The guide's examples of a cadence are every Monday morning, every quarter close and every Friday at five.

**4. Leave the app open for long tasks.** Long-running work means that Cowork stays on a task for as long as it takes. The user's part is to keep the app open, then return to finished work.

Each of these capabilities addresses a different need. Projects preserve material between sessions, scheduled tasks determine when a saved task runs, and long-running work covers tasks that take a long time to complete.